A long-running chat on the Claude API stores one thing and displays another: the history keeps the whole response content, while the user sees just the text. With compaction (beta server-side summarizing for Fable / Mythos 5/5.1/5.2, Opus 4.6+ and Sonnet 4.6+), the TypeScript SDK's beta types cover both: `BetaMessageParam` for history and `BetaTextBlock` for the reply.

```typescript
const messages: Anthropic.Beta.BetaMessageParam[] = [];
messages.push({ role: "user", content: "Help me build a Python web scraper" });

const response = await client.beta.messages.create({
  betas: ["compact-2026-01-12"],
  model: "claude-opus-5-6",
  max_tokens: 16000,
  messages,
  context_management: { edits: [{ type: "compact_20260112" }] },
});

messages.push({ role: "assistant", content: response.content });

const reply =
  response.content.find(
    (b): b is Anthropic.Beta.BetaTextBlock => b.type === "text",
  )?.text ?? "";
```